Marta maintains three tool servers for a logistics company. One keeps a draft shipment in memory for each connection, one labels its logs by connection, and one remembers nothing between calls. She wants to know which of them a protocol upgrade will break.

The relevant change is SEP-2567, "Sessionless MCP via Explicit State Handles", a Model Context Protocol (MCP) proposal created 2026-03-11 with Final status. It removes protocol-level sessions and the `Mcp-Session-Id` header, which is a breaking change for servers that rely on session state. No single fix applies, because the migration path depends on the server's category: stdio servers with process-lifetime state, HTTP servers using the header, servers using it as a telemetry key, sticky-routing gateways, or servers binding auth artifacts to it. Marta sorts each server into a category first. The SEP is a historical record, so she checks the current MCP specification for authoritative requirements.